**Briefing: how a bad actor ranking can mislead**

The breakdown-diagnosis skill in Anthropic's Claude for Manufacturing plugin can rank every asset in a plant by downtime, in a batch mode called the bad actor ranking. The skill names three ways in which this ranking lies if allowed to, and sets a rule for the case where it cannot be built at all.

**Missing history.** A machine with no maintenance records is unreported; the skill does not count it as a good actor. Left at the bottom of the list, it would imply reliability. Claude is told to list unreported assets separately and to say that they are unreported, following the plugin's shared `absent-is-not-zero.md` file.

**Partial windows.** Claude is to state the time window and confirm that each asset has data across all of it. A machine commissioned two months into a twelve-month window will appear better than it is, so the report gives actual coverage in place of the apparent total.

**Weak reason codes.** When stoppages are heavily coded "Other," the ranking by reason is not trustworthy, and the report says so. The skill treats reason code coverage as a finding of its own and regards the gap as worth fixing.

**No maintenance history at all.** Claude is to say that the ranking cannot be produced and what would be needed to produce it. The downtime log alone is not a substitute, because it describes stoppages rather than assets. A ranking built only from stoppages misses every failure caught before it stopped the machine, and those failures are exactly the population that a good PM (preventive maintenance) programme creates.